**Up to 100 links per message**

One hundred is the most links in a single message that Claude fetches unprompted because you typed or pasted them yourself. They have to be in the message box at the moment of sending. The rule belongs to Manual mode for Cowork tasks that run on your computer, in the latest Claude Desktop. Older versions and tasks in the cloud may differ, and organizations that deploy Claude Desktop with their own model provider follow other rules.